**A large log from turn three, cut down at turn thirty**

Suppose a tool returned a large log early in a Claude API conversation and the client later cuts it to save space. Thinking blocks produced after that log were signed against the full text, and preserved thinking checks that text on replay. The size limit belongs at the moment the result is first sent. Afterward, context editing on the server can do the clearing with `clear_tool_uses_20250919` under the `context-management-2025-06-27` beta. Client code may prune only at a declared boundary and as a pure function of the growing history. The API names this mistake `tool_results_rewritten` (kind `blocks_modified`).